One DOM update per token adds up quickly when a browser-based writing assistant shows a long Claude API reply as it streams. The DOM is the page structure that the browser redraws, and changing it for every fragment can mean excessive updates. A developer can cut the number of renders by holding a handful of tokens and rendering them as a group. For web UIs, the suggestion is to consider exactly that: buffer a few tokens before rendering.